`vN/change.md` holds the bucket counts for the categorization round of an eval hill-climb on a Claude-powered app, in place of a content diff for that round. The counts record how many remaining failures fall under each root cause: artifact gap, grader disagreement, harness / infra, structural, or variance. Fixes are then dispatched per bucket, instead of running another content round against all of the failures.